**Q: Searched the Admin API for "buckets" and found no such endpoint. We're building an internal page that shows each EFS customer's registered bucket. What should I be calling?**

Search for External Storage, which is what the Admin API calls these buckets. The call that lists a customer's registered buckets for Enterprise Frontier Safeguards (EFS) is:

```
GET /v1/organizations/external_storage
```

Authenticate the request, then narrow the results with the `user_profile_ids[]` filter, passing the user profile IDs of the customers you want. The filter takes up to 10 IDs, so a page that filters on more customers than that has to spread the IDs over several calls. An empty entry in the filter matches storage that your own organization holds.